**What to do with the Client ID that Okta generates**

Creating an API Services app integration in the Okta Admin Console produces a Client ID, such as `0oa1b2c3d4e5f6g7h8i9`. That value matters again on the Anthropic side of Workload Identity Federation, since it is what distinguishes this service app from others sharing the authorization server's issuer. Copy it in full, neither shortened nor followed by a `*`, into the federation rule's `match` block. The field that takes it is `subject_prefix`, and this pins Claude API access under that rule to the one app.